An operations engineer comparing exported settings found that an empty entry had vanished from an inline table in one version and appeared with different text in another. The run1-toml difference report, in Anthropic's code-migration-kit-with-claude-code repository, saw both outcomes when comparing TypeScript ports of toml 0.10.2's encoder. The scratch port (Translation B) silently dropped null entries. The rulebook-guided port (Translation A) wrote `k = "null"` where Python wrote `k = "None"`.

Amendment 7 proposed extending the rulebook's None→null row. When `null` reaches `dump_value` or `dump_inline_table`, it renders `"null"` in place of `"None"`, and that text difference would be declared accepted and normalized in parity comparisons against the original. Dropping data would not be accepted: null entries inside inline tables must be emitted, never skipped.